# Worked Example: A QBR Deck with Claude for Google Workspace

Anthropic illustrates its Claude for Google Workspace add-on, announced in public beta on October 6, 2026, with a quarterly business review (QBR) deck for a customer. This walkthrough follows that example in Google Slides.

**Opening Claude.** The user has installed the add-on from the Google Workspace Marketplace, or an admin has deployed it to the domain or to selected groups from the Google Admin console. With a deck open, the user chooses Extensions > Claude > Open Claude.

**Gathering material.** Because the user is signed in with a Claude account, the sidebar offers the same models, connectors, and skills as Claude does. Connectors are how Claude reaches other services. Asked for the QBR deck, Claude can pull the account history from Salesforce and recent call notes through the user's Google Drive connector.

**Building slides.** Claude can construct new slides from the deck's own layouts and themes, which makes them match the rest of the deck.

**Approving changes.** Under the default "Ask before edits" mode, each change shows up as an approval card with a summary, and Claude waits for approval before editing. A user who chooses "Accept all edits" instead has Claude work through the task and apply changes without stopping.

**Checking the result.** Claude can then review its own work, flagging text that is hard to read and elements that overlap or run off the slide.

**Reusing the format.** If the user saves the QBR format as a skill, the team can build the next deck with the same format and steps.